# Decision guide: where to look when working on the CopilotKit finance assistant

The CopilotKit finance assistant in anthropics/claude-quickstarts, found at `managed-agents/copilot-kit-ag-ui`, runs a personal finance agent on Claude Managed Agents, which are agents Anthropic hosts with server-side sessions and sandboxed tools. Knowing which part owns which job tells a developer where to start.

**If the question concerns how Managed Agents and AG-UI are translated into each other,** the answer is outside the repository. That conversion is performed by `@ag-ui/claude-managed-agents`, an upstream npm package that the quickstart uses as an adapter.

**If it concerns the CopilotKit runtime or the visual tools,** the repository is the right place. Its own code connects the adapter to a self-hosted CopilotKit runtime and renders the visual tools. The translation logic is left to the package.

**If the goal is to change the agent's definition,** edit `agents/financial-assistant.md`, whose frontmatter holds the configuration and whose prose is the system prompt. Then publish the change with the `ant` CLI, which provisions the agent:

```sh
ant apply
```

A bare `ant apply` publishes a new version of the same agent. The server must be restarted afterward, because it pins sessions to the version recorded in `claude-lock.json`.

**If an overview is needed first,** the project's `CLAUDE.md` contains the architecture diagram, a map of where the interesting code is, and the design notes.